**If I give an agent a few hundred Agent Skills, how does it avoid filling up its context window?**

Agent Skills use progressive disclosure, meaning that information is revealed to the model in stages. Anthropic's January 22, 2026 article says this protects the context window and makes skills composable. At runtime the model is shown only each skill's metadata, which is the name and description from the YAML frontmatter of its SKILL.md file. If Claude determines that a skill is needed, it reads the full SKILL.md. Supporting documentation in a skill's `references/` directory is loaded only on demand. Anthropic says this three-tier approach lets an agent be equipped with hundreds of skills without overwhelming its context window.